During rehearsals, a theatre's stage-management assistant can answer at length, drawing on a large prompt full of cue sheets. Once the curtain rises, the crew needs a line or two, and the developer does not want to disturb the cached prompt.

With the Anthropic Python SDK, the cue sheets stay in `system` as a text block marked with `cache_control`. The show-time instruction goes at the end of `messages` as a mid-conversation system message, an operator entry with `"role": "system"`:

```python
response = client.messages.create(
    model=MODEL_ID,
    max_tokens=16000,
    system=[{"type": "text", "text": STABLE_SYSTEM, "cache_control": {"type": "ephemeral"}}],
    messages=history + [
        {"role": "user", "content": user_message},
        {"role": "system", "content": "Terse mode enabled - keep responses under 40 words."},
    ],
)
```

`STABLE_SYSTEM` is the unchanging prompt and `history` holds the earlier turns. `MODEL_ID` must name a model that supports the feature, since unsupported models return a 400. No beta header is required.